Samir, an innovation lead at a regional bank, has read plenty of abstract advice about AI agents joining teams. What he lacks is a picture of a group actually going through the change. He is expected to guide his own colleagues through it and wants to watch it unfold somewhere first.

"Building Effective Human Agent Teams (Beta)", a short Claude Academy course, is structured that way. It follows a team moving from single-player AI, where people ask AI for help completing tasks, to multiplayer AI, where humans and agents form a team. The course offers a front row seat to what the shift looks like, so that learners can lead the way on multiplayer AI in their own organization. Samir can follow that team's story over 5 lessons and 45 minutes.